How does a worker say it is finished? A developer cleaning album metadata for an indie record label scans each helper agent's text for the word "done". Helpers send half-finished updates, and one song title containing "Done" ended a job early.

The orchestration mode example for the Claude API (Python SDK) makes completion a tool call. Its subagents, the nested agent loops that each run one subtask, receive a `report_findings` tool whose purpose is to bring results back as structured JSON instead of prose. The tool's description makes the call terminal:

```python
"name": "report_findings",
"description": (
    "Report the final findings for your subtask. Call this exactly once, when you are "
    "done investigating; it ends your task."
),
```

The subagent is told to investigate first and report a single time afterward. That one call carries the required `summary` and `findings` fields and ends the task, which replaces both the keyword search and the prose parsing.